**Contacting Claude Support about Okta SSO/SCIM issues**

Claude Support handles four Okta SSO/SCIM situations for Enterprise plans and Console organizations using SCIM provisioning: SCIM and SSO attributes look identical yet people can't access their seats; an admin needs the email Claude recorded during SCIM provisioning for specific people; ghost accounts (wrong-email seats) or rogue free organizations need cleanup; or people hit an out-of-seats error despite available contracted seats. Send the organization's domain, the affected person's email, and screenshots of the attribute mappings.